Hana maintains an internal dashboard for a publishing house. After her job retires an MCP tunnel, she wants to show a record of what was retired, and she needs to know what comes back from the call.

The Claude Admin API's Archive Tunnel endpoint (beta, deprecated in favor of `/v1/tunnels` on the Claude API) answers `POST /v1/organizations/tunnels/{tunnel_id}/archive` with a `BetaOrganizationTunnel` object. It has seven fields: `type`, `id`, `archived_at`, `created_at`, `display_name`, `domain` and `workspace_id`. The `type` is always `"tunnel"`.

```json
{
  "id": "tnl_01Hx9Kp2RtQvMn3sWbYdLcF8",
  "archived_at": "2024-11-01T23:59:27.427722Z",
  "created_at": "2024-10-30T23:58:27.427722Z",
  "display_name": "Production",
  "domain": "a1b2c3d4.tunnel.anthropic.com",
  "type": "tunnel",
  "workspace_id": "wrkspc_01AbCdEfGhJkLmNpQrStUvWx"
}
```

Her dashboard code should accept `null` in `archived_at`, `display_name` and `workspace_id`. Because archival is irreversible, the record describes a permanent change.